A freelance web developer has taken over a client's Laravel application and already uses Claude for coding. She wants help that knows the framework she is working in, and she wonders whether an add-on exists for it.

The Claude marketplace lists a plugin called Laravel Boost for this purpose. Its listing describes it as a Laravel development toolkit MCP server that provides intelligent assistance for Laravel applications. Running as an MCP server is how the plugin gives Claude direct access to the application's structure and capabilities. The areas it covers include Artisan commands, Eloquent queries, routing, migrations, and framework-specific code generation. To use it on the inherited project, she installs the plugin from its marketplace page and then asks Claude for help with her Laravel tasks.